Two questions explain any Access Transparency event (`anthropic_access` or `cmek_preserve`) that has no position in the beta transparency log. Was the organization unenrolled at the time, before enrolling or in a gap between un-enrollment and re-enrollment? Was the event recorded before the organization's log existed, as the older events are for an organization that enrolled ahead of the log's introduction? These are the only cases in which the Compliance API Activity Feed serves such an event without `transparency_log_leaf_index`.